**Q: An old colleague insists Claude is told to write tool calls as strictly valid XML, with whitespace trimmed. True for the Claude API?**

No on both counts. When you pass `tools`, the Claude API builds a tool use system prompt, and it contains these instructions to the model:

```text
String and scalar parameters should be specified as is, while lists and objects should use JSON format. Note that spaces for string values are not stripped. The output is not expected to be valid XML and is parsed with regular expressions.
```

So the prompt states that valid XML is not expected, since parsing relies on regular expressions, and that spaces in string values are kept. It also splits parameters by kind: strings and scalars are given as is, while lists and objects are written in JSON format.